Analysts at a grant-writing consultancy copy funder announcements from the browser into prompts by hand. The firm's developer wants a research agent that finds and reads those pages itself.

Claude Managed Agents can do this through two tools in the built-in toolset `agent_toolset_20260401`: `web_search` and `web_fetch`. With the Anthropic CLI, `ant`, both are switched on in the toolset's `configs` list when the agent is created:

```sh
ant beta:agents create \
  --name "Research Agent" \
  --model '{id: claude-opus-5-6}' \
  --tool '{type: agent_toolset_20260401, default_config: {permission_policy: {type: auto}}, configs: [{name: web_fetch, enabled: true}, {name: web_search, enabled: true}]}'
```

The value is relaxed YAML, so keys need no quotes. Agents are a beta resource, and the `beta:` prefix supplies the `anthropic-beta` header. The firm's second agent only polishes drafts and has no use for the web. For that one, the developer sets `enabled: false` on both `web_fetch` and `web_search`.